Sending an email, looking up today's weather, returning a JSON object with specific fields and reaching an internal API all have something in common: text generation alone doesn't cover them. They represent side-effecting actions, fresh or external data, guaranteed-shape outputs and calls into existing systems. For each of these four needs, the fitting Claude API feature is tool use, in which the developer specifies the available operations and Claude determines when and how to call them.